Two requests to the Claude API can take different amounts of time to finish. One may go to a larger model, one may carry a more complex prompt, or the infrastructure behind the model and the point of interaction may differ. Each of these can change how long the model needs to process the prompt and produce its output. That combined duration for processing and generation is what Claude Platform calls latency.